**First call and retry use different fallback betas. Is that a problem?**

*One service sends our Claude requests with `server-side-fallback-2026-06-01`. A separate retry worker sends `fallback-credit-2026-07-01`. Must I line them up?*

No, mixing them is allowed. Fallback credit, the beta that lets a retry redeem a token from a refused Claude request, needs one qualifying beta on the request that might be refused and one on the retry, and they can differ. Four betas qualify:

- `fallback-credit-2026-07-01`
- `fallback-credit-2026-06-01`
- `server-side-fallback-2026-07-01`
- `server-side-fallback-2026-06-01`

A retry with none of them doesn't meet the requirement. One platform limit applies: Amazon Bedrock and Claude Models on Google Cloud (Google managed) answer `server-side-fallback-2026-07-01` with a 400 error. The pair that you describe avoids that value.